**Q: I'm new to operations work, and I'd like to try the process-optimization skill from Anthropic's Operations plugin on our purchasing routine. What does it want captured about how things run today?**

That is the skill's first step, called "Map Current State", and it gives Claude three instructions. Claude is to document every step, decision point and handoff (the point where work passes from one party to another). It is to identify who does what and how long each step takes. It is also to note manual steps, approvals and waiting times. For your purchasing routine, the map would show each action, the person responsible, its duration, and the places where a request sits waiting or needs an approval.